**I've run communities on Gainsight for years and care mostly about the administrative side. What does the Claude plugin expose there?**

Four of the 13 tools in the Gainsight (Customer Communities) plugin, also called the Gainsight Community MCP, have names starting with admin_:

- admin_community_structure
- admin_moderation_overview
- admin_recognition_overview
- admin_user_overview

Going by their names, they concern the community's structure, moderation, recognition and users. The Claude marketplace listing also says the plugin lets you review moderation queues, browse leaderboards and audit community structure without waiting on a custom export. The other nine tools carry the analytics_ or search_ prefix.